Dele, an engineering manager, is drawing up the plan for his team's Claude Code rollout behind a company-run proxy. His draft has everyone sharing one login to keep things simple, yet he also wants usage reports that name individual people.

A Claude Code gateway setup, in which that proxy sits between Claude Code and the model provider, uses two separate kinds of credential:

* The **developer credential** is personal. Each developer gets their own, issued by the gateway or through a company sign-in. It authenticates that person to the gateway and identifies them in usage tracking.
* The **provider credential** stays with the gateway, which uses it to call the organization's provider account.

Dele should drop the shared login and give every developer an individual credential, since that is what ties usage to a name. Nobody on the team needs the provider credential.